**Self-test: system cards for Claude models whose version starts with 4**

A system card is the document in which Anthropic describes a Claude model, or a group of models, in detail. Answer each item before reading the response under it.

**1. A colleague links the Claude 4 System Card when asked about Claude Opus 4.7. Is there a more specific document?**
There is. The Claude 4 System Card, at https://www.anthropic.com/claude-4-system-card, gives detailed documentation of the Claude 4 models. Claude Opus 4.7 has its own card at https://www.anthropic.com/claude-opus-4-7-system-card.

**2. Name the other Opus 4.x versions that have individual cards.**
They are Claude Opus 4.8 (https://www.anthropic.com/claude-opus-4-8-system-card), Claude Opus 4.6 (https://www.anthropic.com/claude-opus-4-6-system-card), Claude Opus 4.5 (https://www.anthropic.com/claude-opus-4-5-system-card) and Claude Opus 4.1 (https://www.anthropic.com/claude-opus-4-1-system-card). With Opus 4.7, the total is five.

**3. True or false: Claude Sonnet 4.5 and Claude Haiku 4.5 are covered by one joint card.**
False. Claude Sonnet 4.5 is documented at https://www.anthropic.com/claude-sonnet-4-5-system-card, and Claude Haiku 4.5 is documented separately at https://www.anthropic.com/claude-haiku-4-5-system-card.

**4. Where is Claude Sonnet 4.6 documented?**
Its system card is at https://www.anthropic.com/claude-sonnet-4-6-system-card, apart from the card for Claude Opus 4.6.

**5. An application uses Claude Opus 4.8 for one feature and Claude Haiku 4.5 for another. How many system cards describe those models?**
Two cards describe them, one for each model: the Claude Opus 4.8 System Card and the Claude Haiku 4.5 System Card.